# Decision guide: how should the Claude apps gateway reach your identity provider?

The Claude apps gateway makes four kinds of request to your OIDC identity provider (IdP): discovery, JWKS, token and userinfo. Your network decides which route suits them.

**The gateway can reach the IdP directly.** Change nothing. These requests go direct by default.

**IdP traffic must pass through a forward proxy that allows `CONNECT` to IP addresses.** On v2.1.227 or later, add this to `gateway.yaml`:

```yaml
oidc:
  use_proxy: true
```

Also set `HTTPS_PROXY` or `HTTP_PROXY` to an `http://` proxy URL in the gateway's environment. On this route the gateway resolves each hostname itself and asks the proxy for the resulting address. The proxy therefore has to allow `CONNECT` to the IP address of the issuer and of every host named in the discovery document. It must allow the gateway's other outbound requests as well, such as upstreams, telemetry and Google group lookups. The `ca_cert_pem` setting and the gateway's SSRF guard, its check on outbound destinations, stay in force on the proxied path.

**The proxy refuses `CONNECT` to IP addresses, or the pod reaches other hosts only through the proxy and can't resolve public DNS names.** Consider proxy-only egress (v2.1.277 or later), a mode in which the gateway sends hostnames to the proxy unresolved. While it is active, IdP requests follow the proxy, and each IdP hostname is passed along without being resolved first. Turn it on only when the proxy's allowlist is at least as strict as the gateway's own check, because the gateway doesn't check the address a proxied hostname resolves to.

**Proxy-only egress is active, but IdP requests should stay direct.** Set `oidc.use_proxy: false`.